# Walkthrough: a Python backfill loop for the Compliance API Activity Feed

A backfill pages through older activities. This script uses plain HTTP and needs a key with the `read:compliance_activities` scope. On Claude Models on Google Cloud (Anthropic managed) and Claude Platform on AWS, the platform's base URL and credentials replace the key.

```python
import os
import requests

URL = "https://api.anthropic.com/v1/compliance/activities"
HEADERS = {
    "x-api-key": os.environ["ANTHROPIC_COMPLIANCE_ACCESS_KEY"],
    "anthropic-version": "2026-10-21",
}

def backfill(stored_cursor, store, persist):
    cursor = stored_cursor
    while True:
        params = {"limit": 100}
        if cursor is not None:
            params["after_id"] = cursor
        response = requests.get(URL, headers=HEADERS, params=params)
        response.raise_for_status()
        page = response.json()
        store(page["data"])
        if page["last_id"] is not None:
            cursor = page["last_id"]
        if not page["has_more"]:
            break
    persist(cursor)
```

Without a stored cursor, the first request sends only `limit=100`. Each page is stored before the cursor moves, a null `last_id` leaves the cursor alone, and `persist` runs once, after every page is saved.

The `store` callback receives Activity objects. Key them on `id`, which is unique. Each also has `created_at` (RFC 3339), `type`, an `actor` whose own `type` selects its remaining fields, and type-specific fields like `claude_chat_id`. Allow `null` in `organization_id` and `organization_uuid`, which happens for events outside any organization, such as account-level activities. A copied activity names the organization that received the copy. Have `store` accept `type` and `actor.type` values it has never seen and ignore unexpected fields, so that a newly shipped activity type does not stop the run.

One pass is not enough for `ccr_session_deleted`, the record of a deleted cloud session. It can appear hours or days after the Compliance API or the retention policy deletes the session's chat, stamped with the deletion time. Reread older `created_at` windows later and drop repeats by `id`.